The LegalZoom connector is an entry in the Claude marketplace, where its tagline reads "Attorney guidance & tools for business & personal needs." It brings two kinds of help together: document review powered by AI and guidance from attorneys. The listing sums up that pairing in its opening line, "AI-powered document review meets attorney guidance." Both business matters and personal matters fall within the connector's stated scope.